# Pairing session: two engineers draft sample chats for a Claude support bot

*Priya and Tom are writing a Python support chatbot on the Claude API with Claude Opus 5.6, following Anthropic's Acme Insurance example.*

**Tom:** The product descriptions are finished, and I wrote two sample conversations. Is that enough?

**Priya:** Anthropic's guidance is at least 4–5 "good" interactions on top of the static content, meaning the fixed company and product text. They guide Claude's responses, so they should represent the exchange we'd most like a customer to have.

**Tom:** Both of mine are a question and a factual answer.

**Priya:** Samples can also show guardrails and tool calls. Acme's first one turns down a request for commercial insurance, which the company doesn't sell. Its fifth gathers inputs for the quoting tool.

**Tom:** Does the fifth one give a price?

**Priya:** No. The assistant asks four numbered questions and says the tool comes after the answers:

```python
EXAMPLES = """
<example 5>
H: I'd like to get a quote for my car insurance.

A: Certainly! I'd be happy to help you get a quote for your car insurance.
To provide you with an accurate quote, I'll need to collect some information about your vehicle and the primary driver.
Let's start with the basics:

1. What is the make and model of your vehicle?
2. What year was it manufactured?
3. Approximately how many miles have you driven?
4. What is the age of the primary driver?

Once you provide this information, I'll use our quoting tool to generate a personalized insurance quote for you.
</example 5>
"""
```

**Tom:** So `H:` and `A:` are just characters in the string?

**Priya:** Right. That's an excerpt, but all five samples live in that one triple-quoted `EXAMPLES` constant, each between its own numbered tags. Acme doesn't turn them into separate API messages.